A Java consultant has Maven, Gradle and git set up just as he likes on Windows. Before letting an agent build inside a sandbox, he asks which of his configuration files it will see.

The profile grant in Anthropic Sandbox Runtime (Windows alpha), which opens selected profile folders for reading, exposes the configuration of Maven, pip, NuGet, Gradle and git through `.m2`, `%APPDATA%\pip`, `pip`, `%APPDATA%\NuGet`, `.gradle`, `.config\git` and `.config\pip`. It also covers the Python user site-packages in `%APPDATA%\Python` and pyenv-win's Pythons in `.pyenv`.

The limits are specific. Nothing else in `.config` is readable, and the credential stores under `.config` and `.gradle` remain denied. Among the files sitting directly in the profile directory, only `.npmrc` and `.gitconfig` can be read.